**What `"refusal"` means at the end of a Claude stream**

A streamed Claude response may finish with this value:

```json
"stop_reason": "refusal"
```

It signals that streaming classifiers halted the output because of a possible policy violation, a behavior Claude Platform calls streaming refusals. The delivery method involved, in which a Messages API response reaches the client piece by piece over server-sent events during generation, is known as message streaming.